An astronomy club's observing assistant on the Claude API remembers things between sessions in a memory store that any member can write to. The developer plans to load it into the system prompt at first and tighten things later.

Stored memory, or an instruction file others can change such as an `AGENTS.md` or `CLAUDE.md`, goes only in a `tool_result` block when the user would not expect Claude to trust it. That includes the first version. It does not go in a system message, which Claude follows as the developer's own instruction, nor in the text of a user message, nor, in new conversations, in `system`.

Other files have other places. An observing checklist that the member expects Claude to follow can go in a user message. An instruction file that only the developer controls can go in a system message.